Marco runs a lab where three project teams share one Benchling environment. He wants a single question about a plasmid to reach its registry entry, the inventory and the notebook write-ups, yet each scientist should keep seeing only the projects already open to them.

Both needs are met by the Benchling integration for Claude. When Claude sends a query to Benchling, it can search the full breadth of the customer's Benchling environment:

- experimental results and study data
- notebook content such as text and attachments
- structured records like registry items, inventory and templates

Every result follows the access permissions already set in Benchling, so each person sees only the data they are meant to see. Marco's tenant needs Benchling AI (Deep Research), V3 API access including the AI Agents endpoint, and Benchling remote MCP before the team can connect.